**Why Claude's boxes may not line up with the uploaded file**

Boxes drawn on an original image can land in the wrong place even when Claude located the elements correctly. Claude may have resized the upload to suit the model's native resolution, and its pixel values describe that resized picture. A developer using the Claude API can fix this after the response by rescaling the coordinates to the original size. The mismatch can also be avoided altogether by uploading an image that already has the size Claude would process, the approach known as pre-resizing.